**Checklist: closing out a hill-climb round**

Work through these items when a round of an eval hill-climb (`/claude-api hillclimb`) ends. Each round applies one change to a Claude-powered app and scores it on a fixed eval that has a train set and a test set.

- [ ] **All cases have landed.** Hold the score until the batch is complete, since a partial read can show a sign that flips at the end. When someone needs a number sooner, label it `N/total`.
- [ ] **`_state.json` has the new round number.** Do this after every scored round.
- [ ] **`best` was touched only if earned.** Compare the round's test score with the current best. If best is 0.70 and the round scores 0.68 on test, `best` stays where it is.
- [ ] **The status table has a row for this round.** Round 0 is the baseline, and each later round adds one row under this header:

```
| round | change (one line) | test | train | s/turn | out toks | tool calls | $/run | spend |
```

- [ ] **A closing line follows the table.** It names the best round so far and the next change to try, for example: "Best so far: round 1 (test 0.70). Next: combine round-1 rule with `effort=medium` and re-check latency."
- [ ] **The table is at the top of `narrative.md`.** This is the per-round record, and it goes to disk even in a headless run.
- [ ] **`narrative.md` was overwritten, not extended.** Replace the whole file so that it holds the current table with the fresh summary paragraph below it. Stacking a new entry under last round's text turns a snapshot into a log.